A genealogy site lets members upload scans of old parish registers, and Claude returns names, dates and places as JSON records. The developer's spending dashboard adds up only the requests that produced a usable record, on the assumption that a failed one is free.

That assumption isn't safe. Structured outputs (`output_config.format`) make Claude's responses follow a JSON schema, but in rare cases Claude isn't able to match it, and the developer might be billed for that request anyway.

The dashboard should therefore count every request sent to the Claude API as a possible charge, including those that yielded no record. Spotting them starts with the stop reason, which the code should check before parsing. On models later than Claude 5.5, a stop reason can indicate that a response didn't match the schema.